# Design note: where controls take effect in a Claude Desktop SSH session

A Claude Desktop SSH session involves the user's computer, an SSH connection, and a remote machine where Claude Code runs. This note sorts controls by the place where they work.

**The connection.** Desktop leaves `ForwardAgent`, `ForwardX11`, `LocalForward`, `RemoteForward`, `DynamicForward`, `Tunnel`, and `GSSAPIDelegateCredentials` off on its connection, even when the user's SSH config turns them on. In v4.16336.0 or later, that extends to the terminal and to `!` commands. Some or all forwarding still follows the user's config in cases that include a jump host, a `ProxyCommand` that runs `ssh`, and a shared `ControlMaster` connection.

**The SFTP service.** SFTP doesn't see all file access. Claude Code reads and edits files directly on the machine, and some files that Desktop reads, saves, and transfers also skip the service. Two things follow. The SFTP log misses those files, and `Subsystem sftp` options, such as `-R` for read-only access, don't apply to them.

**The remote machine.** A record of the files that a session reads or writes comes from auditing file access here, for example with `auditd` on Linux. Hook policy belongs here too, in this machine's managed settings and not on users' computers, since these are the managed settings that Claude Code reads in an SSH session.

**Windows.** On a Windows remote machine, Claude Code runs on native Windows and runs commands unsandboxed, so a design can't count on the sandbox there. Such a machine should use Microsoft's OpenSSH Server, starting `cmd.exe`, Windows PowerShell 5.1, or Git Bash as the shell.